ZDR, short for zero data retention, is an arrangement that customers of Claude Models on Google Cloud (Anthropic managed) request from their Anthropic account representative. An arrangement held by a different Anthropic organization doesn't extend to the organization created for this offering. ZDR also might not reach every model. Covered Models, a group that includes Claude Opus 5.6, require 30-day data retention, and the exception is an organization that qualifies to use them under ZDR.